**Q: Is there a quick way to get from a symptom to a likely cause when a Zoom Video SDK Android integration breaks?**

Yes. The Video SDK Android preflight runbook in the partner-built Zoom plugin (`anthropics/knowledge-work-plugins`) has a fast decision tree covering three symptoms.

When a join fails immediately, suspect an invalid or expired token, or a session field mismatch; the session fields are `sessionName`, `userName` and the role type. When media state is stuck, look for a listener binding or order issue, or a permission or device problem. When behavior becomes inconsistent after an update, the runbook points to a version mismatch between the wrapper and the native SDK. The tree, like the rest of the runbook, is meant for use before deep debugging.